**When only local sessions can be imported into Claude Desktop on 3P**

Some users of Claude Desktop on third-party (3P) can import the tasks and Code sessions on their own computer but not their claude.ai chats and projects, whether by sign-in or by export file. This is the position of members of a HIPAA-ready claude.ai organization, where the member data export that both methods depend on cannot be enabled. The local option also closes if an administrator sets `allowedOrganizationUuids`, the list of permitted claude.ai organizations under `claudeAiImport`.